It can be tempting to tidy a request before resending it to another Claude model after a refusal, for example by shortening the prompt or removing a tool that went unused. Doing so breaks the match that the retry discount depends on. The same goes for altering thinking blocks. Prompt, tools and thinking blocks must come through identical for the `fallback_credit_token` to be redeemed, which is the matching-request condition of fallback credit, in beta on the Messages API.